**Two entries in our list print identically but compare as unequal**

I was deduplicating the domain list for Claude's web search tool. `аmazon.com` and `amazon.com` both survived. Bug in my script?

Your script is right: those are different domains. The first begins with a Cyrillic `а`, the second with an ordinary ASCII `a`. Swapping in Unicode look-alike characters this way is called a homograph attack, and it can get past the domain filters on Claude's web tools, since the eye sees one name while the filter sees another.

Delete the Cyrillic entry. Then keep every `allowed_domains` and `blocked_domains` value ASCII-only, and audit the entries you already have for non-ASCII characters. In Python, for example:

```python
suspicious = [d for d in domains if not d.isascii()]
```